After a Claude Enterprise administrator has made seats available for SCIM users who were left out of the membership, those users still need accounts provisioned, and a sync can be triggered to do that. These are people who appear in the synced Identity Provider directory but were never added as members. The administrator returns to the Organization and access page, finds Directory sync (SCIM), and clicks the control beside it, labeled "Sync now."